**Q: Odd thing in my logs: Claude API span deliveries arrived gzipped yesterday, and today they're uncompressed. I changed no settings in the Console. Why?**

Your endpoint probably answered a compressed request with an error that triggers the fallback. The Claude API normally compresses its OpenTelemetry delivery requests with gzip and marks them `Content-Encoding: gzip`. When a destination's endpoint answers a compressed request with status `400`, `406`, `415` or `422`, the API immediately sends the same spans again without compression. After that, it usually leaves compression off for that destination's later requests for about a day.

Search yesterday's logs for one of those four status codes followed by an uncompressed request with the same spans. The resend shares the delivery's time limit: each delivery times out after 10 seconds in total, including any resend.